**Q: How do I mark one tool parameter as optional, and limit it to a couple of allowed values, in a Claude API tool definition?**

Both happen in `input_schema`, the JSON Schema object of a client tool. List the mandatory parameters in `required` and leave the optional ones out. Use `enum` for a fixed set of values. In this Messages API definition, `location` is mandatory, while `unit` is optional and limited to two strings:

```json
{
  "name": "get_weather",
  "description": "Get the current weather in a given location",
  "input_schema": {
    "type": "object",
    "properties": {
      "location": {
        "type": "string",
        "description": "The city and state, e.g. San Francisco, CA"
      },
      "unit": {
        "type": "string",
        "enum": ["celsius", "fahrenheit"],
        "description": "The unit of temperature, either 'celsius' or 'fahrenheit'"
      }
    },
    "required": ["location"]
  }
}
```

Each property also carries a `description` of its own, separate from the tool's.